**Q: I can't decide whether my project should be an agent or a fixed workflow. Does the Claude Academy course for Vertex AI address that choice?**

Its last topic section, "Agents and workflows", covers both sides. In the Claude Academy course "Claude with Google Cloud's Vertex AI", that section has lessons on three kinds of workflow: parallelization workflows, chaining workflows and routing workflows. It then turns to agents, with lessons titled "Agents and tools" and "Environment inspection". The lesson closest to your question is "Workflows vs agents", which comes last, after both approaches have been presented. A quiz on agents and workflows follows, and after that the course's final assessment.